**Tracking Share Subscriptions in the Zoom Video SDK for Windows**

A user of the Zoom Video SDK has one video stream but can have several share streams. Each share stream is represented by an `IZoomVideoSDKShareAction` object, called the share action, which arrives in the `onUserShareStatusChanged` callback. For this reason the Windows screen share guide in the Zoom plugin's video-sdk skill (anthropics/knowledge-work-plugins) recommends recording subscriptions per share action. It attributes failures to handle multiple shares to not tracking by ShareAction, and it suggests a map with the share action pointer as its key:

```cpp
std::map<IZoomVideoSDKShareAction*, bool> subscribedShares_;

// Subscribe
subscribedShares_[pShareAction] = true;

// On session leave - cleanup all
for (auto& pair : subscribedShares_) {
    // Unsubscribe each
}
```

Entries come and go with the share's status. On Start, the app subscribes to the share canvas and records the subscription. A Pause asks for nothing more than an optional "paused" UI. When Resume arrives, the app re-subscribes if that is needed. Stop brings three jobs: unsubscribing from the canvas, clearing the share window and removing the share from tracking.

The other exit is the session itself. Shares may still be subscribed when the app leaves, and the guide lists not unsubscribing as the cause of a crash on session leave. Its solution is to call `unSubscribeWithView` before cleanup, which is the purpose of the loop above: it visits every tracked share so that each can be unsubscribed. The guide's complete example puts this work in a method named `CleanupAllShares` and calls it from the leave callback:

```cpp
void onSessionLeave() override { CleanupAllShares(); }
```